A manufacturer's Google Cloud organization has accumulated rules on encryption keys, locations and object deletion. A developer building its maintenance-manual search tool wants to know which ones could interfere before she creates a bucket for Claude's safety data.

She is setting up customer-owned storage in Enterprise Frontier Safeguards (EFS, in beta), where a Terraform file creates a bucket for Sealed Safety Data and an `HSM` Cloud KMS key that encrypts it. Five constraints need checking:

| Constraint | Requirement |
| --- | --- |
| `constraints/cloudkms.allowedProtectionLevels` | Allows `HSM` |
| `constraints/gcp.resourceLocations` | Allows the bucket's region |
| `constraints/storage.softDeletePolicySeconds` | Allows 0 |
| `constraints/gcp.restrictCmekCryptoKeyProjects` | Allows this project |
| `constraints/storage.retentionPolicySeconds` | Doesn't apply to this project |

The last row differs in kind. The first four must permit a particular value, whereas the retention constraint must not cover the project at all.